`/law-student:cold-start-interview`, the setup interview of the law-student plugin in anthropics/claude-for-legal, comes in a quick and a full version. The quick version is described as 2 minutes and records year in school (1L/2L/3L/bar prep), current classes and, if applicable, the bar exam date. The full version is described as 15 minutes and adds the default learning style (drill-me vs. explain-to-me), weak areas, past materials such as outlines, graded essays and old exams, professor exam history drawn from uploads, and flashcard subjects.